Developers who learn that the Claude API rejects some memory store calls from cloud sandboxes with `limited` networking may wonder whether their agent loses its memory access. In Claude Managed Agents (beta), the memory store restrictions reach only Claude API calls, such as sandbox code changing a store through the API. What continues to function under the limited-sandbox restrictions is a mounted memory store.